A developer adding customer-paid Claude usage to a bug-tracking product needs a checklist of what the server sends before a customer approves. In Linked billing, a Claude API beta, that call is the pushed authorization request to `https://auth.claude.com/v1/oauth/par`. Its JSON body, written as a Python dictionary:

```python
{
    "response_type": "code",
    "client_id": CLIENT_ID,
    "redirect_uri": "https://app.example.com/claude/billing/callback",
    "scope": "billing:attribution",
    "connection_type": "organization_shared",
    "connection_auth_target": "platform",
    "user_profile_id": user_profile_id,
    "state": state,
    "code_challenge": code_challenge,
    "code_challenge_method": "S256",
    "client_assertion_type": "urn:ietf:params:oauth:client-assertion-type:jwt-bearer",
    "client_assertion": client_assertion,
}
```

`client_id` is the app's client ID, and `redirect_uri` is its registered redirect URI. `user_profile_id` names the profile, the record that stands for this customer. `state` is a random value stored on the back end, and `code_challenge` is made from the PKCE code verifier, a random secret. `client_assertion` is a JWT from the developer's identity provider for the app's **Expected audience**.